Bluenote's document processing agents, built with Claude, extract key information from scientific documents in minutes instead of hours. They scan hundreds of pages to identify critical data points, research findings and regulatory requirements. A second type, Bluenote's technical documentation agents, creates regulatory documents with proper citations, generating the study reports, validation documentation and compliance forms needed throughout drug and device development. Both descriptions come from Anthropic's case study on Bluenote.